Telling noise apart from a real change in ad performance requires context: the account's average, the number of leads behind the week's figure, and the conditions that week. In one sample case, USD 89 per lead against a USD 54 average came from only 6 leads during a rainy week, so the recommended verdict was normal swing for that account and nothing to do yet. Anthropic's Small Business plugin gives this as the good response to a single-week spike in its ad-manager skill.